Aiko is designing an internal dashboard of her Claude Enterprise company's Claude add-ons and must choose its columns. The List Plugins endpoint of the Claude API, `GET /v1/organizations/plugins`, returns Plugin objects in its `data` array. An example object shows what she can draw on:

```json
{
  "id": "plugin_01JyHfbRkZvD1gW7oTqXc3Ne",
  "components": [
    {"description": "description", "name": "review-pr", "type": "skill"}
  ],
  "content_scan": {
    "assessment": "warn",
    "reason": "credential_exposure",
    "status": "completed"
  },
  "created_at": "2026-03-14T09:26:53.589793Z",
  "created_by": {
    "email_address": "user@example.com",
    "type": "user_actor",
    "user_id": "user_01WxYzAbCdEfGhJkMnPqRsTu"
  },
  "description": "Reviews pull requests against your team's conventions.",
  "display_name": "Code Review Helper",
  "latest_version_id": "pluginver_01KaZmQpRsTuVwXyZ2b4c6d8",
  "manifest_version": "1.2.0",
  "marketplace_id": "marketplace_01HxQ3v9KpZ2mTn8RwLc4Ys7",
  "name": "code-review-helper",
  "organization_installation_preference": "auto_install",
  "organization_installation_preference_inherited": true,
  "owner": {"type": "organization"},
  "reach": "contained",
  "served_version_id": "pluginver_01K9wPcHd4Rm2Tx8Vq6Ln3Sb",
  "served_version_pinned": true,
  "type": "plugin",
  "updated_at": "2026-03-14T09:26:53.589793Z"
}
```

The object has `type: "plugin"` and an `id` prefixed `plugin_`. Aiko can show `display_name` as the title, `components` for contents such as a `skill`, and `content_scan` with its `assessment`, `reason` and `status`. The Plugins API excludes Claude Platform (Claude Console) organizations and organizations with HIPAA readiness enabled.